A QA tester sees errors in a set-top box's log every few seconds while she is still fishing her phone out to approve the Zoom sign-in, and she wonders whether to file a bug. If the error code is `authorization_pending`, the behavior is expected. During polling in Zoom's Device Authorization Flow, that code means the user hasn't authorized yet, so the device keeps polling at its current interval.

The Zoom plugin's OAuth flows guide in anthropics/knowledge-work-plugins catches the failed token request, reads the code from `error.response?.data?.error`, and reschedules its `poll` function with `setTimeout`:

```javascript
const errorCode = error.response?.data?.error;

if (errorCode === 'authorization_pending') {
  // User hasn't authorized yet, keep polling
  setTimeout(poll, currentInterval);
}
```

Here `currentInterval` is the wait in milliseconds, and this branch leaves it unchanged.